Katana Cloud Inventory, used in Claude, can "turn paperwork into orders," according to its listing in the Claude marketplace. The listing names three kinds of paperwork: photos of production sheets, order emails and supplier quotes. These become manufacturing orders, sales orders and purchase orders. Katana itself is inventory management software aimed at product businesses.